Skills in Claude address the nuisance of reusing a long prompt. A skill is a folder of written instructions that Claude reads in full only when a job calls for them. Take a funding search prompt: without a skill, the user must find it and paste it each time. Adding it to the instructions in Settings avoids the pasting, but those instructions are added to every chat, including chats that have no use for them.